Working out which skill a usage row describes takes four fields in the response of `GET /v1/organizations/analytics/skills`, the Claude API's Get Skill Usage endpoint for Claude Enterprise organizations with a `read:analytics` key. The skill's name is in `skill_name`. If that value is an opaque id, a human-readable label may appear in `skill_display_name`, which is null in several cases, including most members' own skills. The plugin it came from is in `plugin_id`, null when unknown and for Anthropic's plugins. How it is shared on claude.ai is in `share_status`, null for skills used only in Claude Code or Office or before share-status reporting is available for the organization.